Claude does not read an entire Agent Skill into context at the start. Because Skills are stored on a filesystem, their contents can wait there until a task requires them, and the three content types a Skill may contain each arrive at their own moment. This staged, as-needed loading, which avoids consuming context upfront, is called progressive disclosure.